**Q: Our MCP connector code sends `mcp-client-2025-11-20`. Do we add `mcp-client-2026-09-15` next to it, and which platforms have it?**

Replace the older header. The `mcp-client-2026-09-15` beta includes `mcp-client-2025-11-20` and is sent in its place, so one MCP header does the job.

As for platforms, `mcp-client-2026-09-15` is available on the Claude API and on Claude Models on Google Cloud (Anthropic managed). One reason to move is tool changes by value: combined with `inline-tools-2026-09-15`, it lets a `tool_addition` block in a `role: "system"` message define an `mcp_toolset` mid-conversation. Check your response parsing when you switch, because a response for which the API fetched a server's tool list begins with `mcp_tool_listing` blocks.